Untouched recent turns can still cause a 400 error once the start of a Claude API conversation has been trimmed by the client. Consider a support bot that drops its ten oldest exchanges, or writes a digest in their place, and resends the rest word for word. On a model with preserved thinking, the reasoning in the surviving turns depended on what came before, and that history no longer exists. The mechanism catching the mismatch is the prefix check. The remedies are removing the affected thinking or sending `"drop_block"`.